Holding engineers to Claude Code versions that the organization has actually assessed requires an upper bound as well as a lower one. A floor alone lets every newer release start. In managed settings, the ceiling is `requiredMaximumVersion` and the floor is `requiredMinimumVersion`. Move the floor upward each time a newer build is approved, since subsequent releases have fixed more gaps in how managed settings are enforced.